# Briefing for General Counsel: Legal Responsibilities Under Reg Monitor

**Subject:** Reg Monitor, Anthropic's Claude Managed Agent template (claude-for-legal repository) that screens regulatory feeds and writes a digest.

**Before launch: header language.** The template's `agent.yaml` contains a headless append instructing the agent to place the team's configured work-product header at the top of its output. The README asks that the general counsel (GC) verify that wording before the feature is turned on.

**Before launch: two settings that drive triage.** A worker named `materiality-filter` reads both from the regulatory-legal configuration.

- `## Materiality threshold` defines three tiers: always material, review-worthy and FYI. It reflects the team's own calibration and is not law. A stale threshold produces stale triage, a low one floods the digest, and a high one misses obligations with deadlines, so it should be rechecked before scheduled runs are enabled.
- `## Regulators we watch` is the watchlist, to be updated as the organization's footprint changes. The README treats it as the team's own coverage assertion. An unlisted regulator may still publish something material, and the omission is a configuration bug rather than a feed bug.

**After launch: review every digest.** In the README's words, items are "screened leads, not legal conclusions." The filter applies a threshold and exercises no legal judgment, so an "informational" item may be material and a "material" one may not apply. A licensed attorney decides whether an item requires action, disclosure, policy change or escalation.

**After launch: gap results.** The policy gap check heuristically compares new regulatory text against the policy library as a first pass, without assessing legal applicability. A reported "gap" goes to a lawyer as a lead, and "aligned" does not certify compliance.